**Anthropic-managed or Google-managed: does it matter for shell access?**

Claude Models on Google Cloud come in an Anthropic-managed form and a Google-managed form, and letting Claude request shell commands is stable on both. The same holds for Amazon Bedrock, including bedrock-runtime, as well as Claude Platform on AWS, Microsoft Foundry and the Claude API itself. The feature behind that access is the bash tool (`bash_20250124`), which carries stable status on every one of these platforms.